**How do I get a list of the breakout rooms in a meeting from my Windows app built on Zoom's Meeting SDK?**

Use the Data role, the `IBOData` interface that reads breakout room information. `GetBOMeetingIDList()` returns an `IList<const zchar_t*>*` of room IDs, and `GetBOMeetingByID(roomId)` turns each ID into an `IBOMeeting*`. The breakout rooms example in the Zoom plugin's meeting-sdk skill (a Claude plugin for Zoom integrations) treats a null ID list as meaning there are no breakout rooms, and it null-checks each room before using it:

```cpp
IList<const zchar_t*>* roomIds = data->GetBOMeetingIDList();
if (!roomIds) {
    std::cout << "[BO] No breakout rooms" << std::endl;
    return;
}
for (int i = 0; i < roomIds->GetCount(); i++) {
    const zchar_t* roomId = roomIds->GetItem(i);
    IBOMeeting* room = data->GetBOMeetingByID(roomId);
    if (room) {
        std::wcout << L"  Room: " << room->GetBOName() << std::endl;
    }
}
```